**`$schema` in an MCP tool's `inputSchema`**

The `$schema` field inside a tool's `inputSchema` selects the JSON Schema dialect that describes the tool's arguments. Under the Model Context Protocol (MCP) specification version 2026-07-28, a schema that leaves the field out uses the default dialect, JSON Schema 2020-12. This tool definition relies on that default:

```json
{
  "name": "calculate_sum",
  "description": "Add two numbers",
  "inputSchema": {
    "type": "object",
    "properties": {
      "a": { "type": "number" },
      "b": { "type": "number" }
    },
    "required": ["a", "b"]
  }
}
```

Adding `"$schema": "http://json-schema.org/draft-07/schema#"` to the `inputSchema` object makes it an explicit draft-07 schema.